# Runbook: startup and shutdown rules for a Claude project tagging run

Use this runbook for any scheduled job that calls the project tag endpoints of the Claude Admin API. These endpoints are in beta and need the beta header `ce-project-tags-2026-10-09`. A tag key is a name defined for the organization, and a project tag is that key with a value.

**1. Begin by listing tag keys.**

```
GET https://api.anthropic.com/v1/organizations/apps/project_tag_keys
```

A `404` error on this List Project Tag Keys request ends the run. Do not continue to the project requests.

**2. Read `allow_any_value` fresh.** An owner can flip a tag key's `allow_any_value` at any time, so a copy saved by yesterday's run must not be reused.

**3. Pick the endpoint for each step.** The paths below share the prefix `https://api.anthropic.com/v1/organizations/apps`.

| Step | Endpoint | Request |
| --- | --- | --- |
| Inspect one key | Get Project Tag Key | `GET /project_tag_keys/{project_tag_key_id}` |
| See a key's values | List Project Tag Values | `GET /project_tag_keys/{project_tag_key_id}/values` |
| Extend a key's list | Add Project Tag Value | `POST /project_tag_keys/{project_tag_key_id}/values` |
| Read a project's tags | Get Project Tags | `GET /projects/{claude_project_id}/tags` |
| Set or remove tags | Update Project Tags | `POST /projects/{claude_project_id}/tags` |

**4. Pass project IDs through untouched.** The `claude_project_id` is an opaque string. Don't parse, trim, or reformat it before placing it in the path.

**5. Pace the requests.** All of these calls count toward the organization's Admin API rate limit. A request covers a single project or adds a single value, so a large job makes many requests and its schedule has to allow for that limit.